A school's lone web developer extracts dates and fees from parent emails with a PHP script. She begs Claude in the prompt to answer in a fixed format, then patches the replies that stray. An old snippet she found sets `output_format`, and she is unsure whether to copy it.

Structured Outputs is the feature for this job. The Anthropic PHP SDK (anthropic-sdk-php) first supported it as a beta in version 0.4.0 (2025-11-24). Version 0.5.0, released on 2026-01-30, added support for Structured Outputs in the Messages API and migrated the message format so that it is sent in `output_config` rather than `output_format`. On 0.5.0 or later she puts the format in `output_config` and treats the snippet as the older approach. Structured output helpers for messages followed in 0.7.0 (2026-03-16).